"Why did it stop asking me?" wondered Amara, a technical writer who keeps a small set of house-style instructions for Claude Code. She used to confirm their use, and after updating she saw that they ran with no prompt, while she expected a confirmation as before.

Her instructions are packaged as a skill, and Claude Code 2.1.19 changed how certain skills are approved. From that release, skills without additional permissions or hooks were allowed without requiring approval. The condition matters: the change covered only skills that carry no extra permissions and no hooks. Amara's style skill has neither, so it fell within the new rule. A skill that does come with additional permissions or with hooks was not included in this 2.1.19 change.